When an agent built on one of Claude's latest models starts so many bash commands at once that the system slows down, the cause is the model's habit of running independent tool calls in parallel. That habit responds to prompting in both directions, so it can be dialed back as well as boosted. To get less parallel execution, add an instruction like "Execute operations sequentially with brief pauses between each step to ensure stability." to the prompt.